**My stream produced more output than the `max_tokens` I sent. We use `fallbacks`. How is that possible?**

The limit applies to each attempt separately. With server-side fallback (beta, `server-side-fallback-2026-07-01`), an attempt is one model's try at the request, and its `max_tokens` caps only what that model writes. A stream that includes text from a model that refused partway and then text from the fallback model can exceed a single limit in total.

That follows from how attempts are built. Each one begins with the original request and layers its own entry on top, taking nothing from earlier attempts. Fields such as `messages`, `system`, `tools`, and `tool_choice` pass through unchanged, and the request's `service_tier` applies to every attempt.